Add a Telemetry Destination Workspace, a beta endpoint, is called on the Claude API at `api.anthropic.com` with a POST that sends no body. The curl command sets `Content-Length: 0`, passes `anthropic-version: 2026-10-21`, and sends the API key as a bearer token. `$DESTINATION_ID` is the telemetry destination and `$WORKSPACE_ID` is the workspace to add to its list.

```bash
curl https://api.anthropic.com/v1/organizations/telemetry_destinations/$DESTINATION_ID/workspaces/$WORKSPACE_ID \
    -X POST \
    -H 'Content-Length: 0' \
    -H 'anthropic-version: 2026-10-21' \
    -H "Authorization: Bearer $ANTHROPIC_API_KEY"
```